Site reliability engineer Marcus is on call during a rollout. He wants a terminal window where his MCP (Model Context Protocol) server's events appear as the server sends them. So far he has been re-running a polling command by hand.

What he wants is push delivery, the `events/stream` method of the Events extension (2026-07-28 protocol and later). The MCP Inspector CLI doesn't offer it as a one-shot method. Each CLI run connects, invokes the single request named with `--method`, prints the result and exits, while `events/stream` is a long-lived subscription.

Marcus should use `mcpdo events/stream`. The mcpdo connection client connects once and keeps the connection open between commands, which suits flows that span one session, such as subscriptions. The one-shot `mcp-inspector --cli` mode remains the tool for `events/list` and for single `events/poll` requests.